**Q: To save time, I'd like to copy the old config into the replacement for our compromised MCP tunnel. It dates from the research preview, and its Claude Enterprise page said "This is a beta tunnel." Any problem?**

Yes. A tunnel with that banner is replaced using new files, for a different reason on each platform. On Helm, begin with a new `values.yaml`: chart 3 refuses both the values and the images of chart 2, the research preview's chart. On Docker Compose, create a new directory, because the old `.env` can still hold the old token or key.

Editing the tunnel ID and domain in existing files is only for tunnels that didn't show this banner. Either way, the new tunnel uses new tokens and a new certificate authority.